**I'm new to this and browsing the anthropics/claude-agent-sdk-demos repo. What could the email-agent demo actually do in its first version? Did it come with anything to learn from?**

Searching mail was the feature. Version 1.0.0 of the email-agent demo, dated 2025-08-01, added support for searching email over IMAP with various criteria. IMAP is a protocol that lets a program access messages kept on a mail server.

There was learning material too: the same release came with email search examples and documentation. The code was written in TypeScript and included a class named `EmailSearcher`, and the release as a whole was called the Email IMAP Search Script.